The `native-tls` option of the `anthropic` crate replaces rustls with the TLS library of the system. TLS is the protocol that encrypts the connection to the Claude API, and rustls is what the Anthropic Rust SDK (beta) uses for it while this Cargo feature is off. To make the switch, run:

```bash
cargo add anthropic --features native-tls
```